Per tool, a Claude Managed Agents developer can decide two things about an MCP (Model Context Protocol) server's tools: whether the tool is on, and which permission policy governs it. Add the tool's name to identify it and the entry is complete, with three fields at most: `name`, `enabled`, `permission_policy`. Leave out `type`, and leave out any web setting meant for `web_search` or `web_fetch` in the agent toolset. These entries are the `configs` of an `mcp_toolset`.